**8,192 and 128: character caps for a Claude Tag admin form**

An internal form that writes Claude's Slack settings has two character caps to enforce. The larger, 8,192, covers the guidance text, and the form can trim white space from both ends before counting because the API measures the trimmed text. The smaller, 128, covers the model ID or model line. These caps belong to the `instructions` and `model` settings of the Claude Tag API, which is in beta and available only to Claude Enterprise organizations.